What ends up in the URL differs between the two ways of getting one project tag value's numbers from the Usage and Cost Analytics API. Filtering writes the key and the value there, within reach of request logs. Grouping writes just the key, returns a row per value for you to pick from, and is bound by the grouping limits. The character after `tags` tells them apart: a bracket for the filter, `tags[claude_project][team][]=search`, and a dot for grouping, `group_by[]=tags.claude_project[team]`. Only the key and value are yours to change; `claude_project` is fixed. Both forms are in beta under `analytics-usage-cost-2026-08-24`.